Looking for a way to delete or archive a Memory Version in Managed Agents (beta) leads nowhere, because this resource supports neither operation. That sets it apart from memory stores, which have both, and from memories, which can be deleted. For a Memory Version the SDK provides a third verb: `redact` in Python and TypeScript, `Redact` in Go.

```
memory_stores                   delete, archive
memory_stores.memories          delete
memory_stores.memory_versions   redact
```